Two lawyers on a patent team disagree about what "coupled to" means in a claim, and the answer changes whether a competitor's circuit matches. Down the hall, a colleague is unsure which list of elements governs her negligence count.

Neither question is settled by the `/claim-chart` skill in Anthropic's claude-for-legal `litigation-legal` plugin. The skill states that it does not decide claim construction, meaning the interpretation of claim terms, in patent matters, or the controlling elements in civil matters. It flags disputed terms or baseline elements and charts under stated assumptions.

For the patent team, the spreadsheet includes a `_constructions` sheet of disputed terms and assumed constructions, and `construction-dependent` cells are yellow. For the colleague, the skill has Claude take a baseline list from `references/element-templates.md` and confirm the controlling pattern instruction or statute with her before mapping.